`/written-consent` is a skill in the corporate-legal plugin, also called the Corporate Counsel plugin, in Anthropic's GitHub repository anthropics/claude-for-legal. It drafts a unanimous written consent of a company's board or of a board committee, in that company's house format, after searching a consents repository for precedent. The skill handles multi-resolution consents, director conflict flags, state-law notice requirements and signatory tracking. It also carries a built-in scope warning that applies to major one-off actions.